A developer of a podcast research helper has Claude open the links found in show notes that users paste in. Writing a "how it works" page, he is about to say that reading a link leaves no record anywhere.

That claim goes too far for the web fetch tool on Claude Platform. The tool, which retrieves webpages and PDFs for Claude, is eligible for Zero Data Retention (ZDR). Restrictions apply to Covered Models, and `web_fetch_20260209` and later versions are not eligible for Legacy ZDR or EFS ZDR by default. Even where the tool is eligible, the site on the other end follows its own rules. Website publishers might retain request data, such as the URLs that were fetched and request metadata, according to their own policies.

An accurate description would say that fetched content is returned in the API response and that publishers may keep records of the request.